Managed Agents webhooks carry session state transitions from Anthropic to your server. Each one is a POST to an HTTPS endpoint that you provide, and registration happens in the Console. The payload is thin, meaning that it holds IDs only. Payloads are also HMAC-signed. Webhooks sit beside streaming and polling as one of three ways to receive events in Claude Managed Agents.